**Fire URL and Generate token**

**Fire URL** and **Generate token** supply the address and credential for an API trigger on an existing Claude Code cloud scheduled task (research preview). To reach them:

1. Click the task at claude.ai/code/routines, open the menu next to its name and select **Edit**.
2. In the **Trigger** row, click **+** and select **API**.
3. Copy the **Fire URL**, then click **Generate token**.

The token is shown once and can't be retrieved later, so copy it immediately and store it somewhere secure. The trigger is active from the moment the token is generated, with no need for **Save changes**.